The keyless Console sign-in in Claude Code (v2.1.242 or later) signs you in to the Claude Console without an API key and stores an OAuth token as an Anthropic profile. Claude Code refreshes that token automatically for as long as the sign-in itself lasts. Once the sign-in ends, requests fail with an expired profile login error, and they keep failing until you sign in again.